**Web fetch settings on the Capabilities page**

The organization's web fetch settings, located on the Capabilities page of the Claude Console, govern `web_fetch` in Claude Managed Agents sessions (beta header `managed-agents-2026-04-01`). When they define allowed or blocked domains, the requested URL must pass that list as well as the agent's per-tool lists, and so must every URL a redirect leads to. A call for an excluded URL returns an error result to the agent. When an administrator turns web fetch off, calls also return an error result, and the session continues.